**Your own tooling** is the only setup choice that has you create IAM roles by hand for Enterprise Frontier Safeguards (EFS, in beta) customer-owned storage on Amazon S3. Select it in the **Create in AWS** step of the Claude Console's **Connect storage** dialog and it lists role ARNs. Create one role for each ARN, using the exact name that the ARN contains. With CloudFormation or Terraform, the deployed stack or the apply has already created all the roles.